After a refactor, a freight-forwarding startup's Python service began marking valid hand-made sign-offs as lapsed. The new test was `state == "in_force"`, applied to each `attestation` in the Security posture results from Claude Platform's Compliance API. An attestation is a person's sign-off on a security control, and its `state` says whether it is in effect. `in_force` means it is, but a `null` state means the same thing; `null` appears only on manual controls, which is why only those broke. The states `review_due`, `setting_changed` and `check_passing` mean it is not in effect, and any unknown `state` should be read as not in effect too. An allowlist covers every case:

```python
def in_effect(control):
    att = control["attestation"]
    return att is not None and att["state"] in ("in_force", None)
```

A `null` `state` differs from a `null` `attestation`, where the response shows no attestation at all.